Pointing Claude Code in "a really narrow and right direction" before it starts work calls for a stage where necessary details are spelled out and every assumption is known. David Loker, VP of AI at CodeRabbit, assigned that role to a higher-level orchestration step that comes earlier than Claude Code and is not intended as a substitute for its Plan Mode. The step he was describing, in Anthropic's May 27, 2026 article, is CodeRabbit's planning system.